**Q: I haven't updated Claude Desktop in ages, and the colors mod Claude wrote for me does nothing in the Code tab. Is updating enough?**

Updating is the first of several steps. A Claude Code mod that colors the Desktop app's Code tab requires Claude Code v2.1.324 or later in that tab. When an old version is the cause, update the Desktop app, restart it, and start a new local session in the Code tab. Because Claude wrote your mod, ask for the mod again in that new session.

One setup never shows mod colors: with a third-party provider instead of a Claude account in Claude Desktop v5.11492.5 or earlier, the Code tab keeps its own colors. If you're current and colors are still missing, check for an unloaded mod, a refused theme, or another mod's `$.theme` call.